`CacheCreationInputTokens` and `CacheReadInputTokens` are two properties on `response.Usage` in the Claude API C# SDK. They are the way to verify prompt cache hits after a Messages API call. The first concerns input tokens for cache creation, and the second concerns input tokens read from the cache.

```csharp
Console.WriteLine(response.Usage.CacheCreationInputTokens);
Console.WriteLine(response.Usage.CacheReadInputTokens);
```